**Reporting fraud-screening results without altering the numbers**

Dollar amounts and rules in a final fraud-screening summary must come only from the deterministic floor, the code-based detection tier that runs with no model calls. Numbers are to be copied verbatim from the workflow result. The summary covers total exposure and the ranked referrals, listing NPI, schemes, exposure $ and confidence for each, and it includes `meta.disclaimer` whenever that field has a value. These are the instructions given to Claude in the "Relay" step of the fraud-detection skill, part of Anthropic's anthropics/healthcare GitHub repository.